Sharing a Claude artifact with everyone in your organization, on Team and Enterprise plans, means anyone in that organization can open it, including people you never sent the link to. Before choosing that option in Share, look through what the artifact contains, and include its saved entries (the information people have typed into it) in that check. When the audience should be small, add only those specific people instead.